Between site visits, a construction project manager often joins calls late and unprepared. He wants one glance at his phone to tell him what is coming next, what matters for it, and how to get in, but he is unsure how to word the request to Claude.

Anthropic published a prompt for this when it announced Claude's Home Screen widgets, in beta, on December 14, 2026:

"Make me a Home Screen widget with my next meeting, what I need to know for it, and a button to join."

In Anthropic's example, the widget showed a Budget review in 24:56, a Join button, two notes, and the location Cedar + video. He can start with the same prompt in the updated Claude app, though Anthropic notes that his widget may look different.